Viktor runs the platform team at a logistics firm and has a pool of servers and containers with spare capacity. He wants Claude Code cloud sessions to execute on that hardware.

The Claude Code command `claude self-hosted-runner` is built for this. It starts a runner process that registers the machine or container with a self-hosted environment and hosts Claude Code cloud sessions on the organization's own infrastructure. Claude Code v2.1.224 or later is required. As a first-time operator, Viktor begins with the guided walkthrough:

```bash
claude self-hosted-runner setup
```

Two more subcommands matter afterward. If a deployed runner misbehaves, `claude self-hosted-runner doctor` diagnoses it. When he wants on-demand runners, `claude self-hosted-runner orchestrator` spawns them.